To show Claude how she writes, Annelise, a wedding photographer, has been copying emails out of her inbox one at a time and pasting them into the chat. Twelve messages in, she wonders whether Claude could simply read them where they already are.

Connectors do that job. Claude is more powerful when it works directly with a person's systems, and a connector is what gives it access to a tool. Annelise adds one connector for each tool she wants Claude to use, so mail and Slack would mean two connectors. Permissions and access remain under her control.

This matters for "Write in my voice" in Claude Cowork, the workflow that saves a writing profile as a /my-voice skill, because it runs almost entirely through connectors. Exporting a folder of writing samples is an alternative to connecting mail.